It is late afternoon, and Amara, a data engineer, has edits spread over several files of an ingestion service. She would like someone to look over everything she has changed for security holes before she hands the work to her teammates.

In Claude Code, one slash command (a command that begins with `/`) covers this:

```
/security-review
```

Running `/security-review` performs a comprehensive security review of all pending changes, so the review takes in her whole set of edits. The README of anthropics/claude-code-security-review says that Claude Code ships the command by default and that simply running it is enough. It also says the command offers the same security analysis capabilities as the Claude Code Security Reviewer GitHub Action workflow, which examines pull requests, but from inside the Claude Code development environment where Amara is already working.